Hannah, a front-end developer, watched a colleague open a small preferences menu in his terminal by typing one slash command. Back at her desk she tries the same thing in the chat panel of her editor, and no menu appears.

Her colleague used the Claude Code `/config` command, which is part of the terminal interface. The VS Code chat panel doesn't open it, and neither does the desktop app. In those two places Hannah has two routes: she can edit a settings file, or she can use the app's own settings.

Editing a file works because the terminal, the VS Code and JetBrains extensions, and the desktop app all read the same settings files on her machine. For a personal preference across every project, she opens `~/.claude/settings.json` in her editor and adds or changes the key.